**Failing a build when an MCP server is down or missing a tool**

A CI build should break in two situations: the MCP server is unreachable, or it doesn't offer an expected tool such as `get_weather`. One shell pipeline covers both, provided the script starts with `set -euo pipefail`. It lists the tools as JSON, maps `.result.tools` to names and searches for the expected one. The listing comes from the MCP Inspector CLI's `tools/list` method, run with `--stored-auth-only` so that no browser opens:

```bash
set -euo pipefail

mcp-inspector --cli --config ./ci-servers.json --server my-server \
  --stored-auth-only --method tools/list --format json \
 | jq -e '.result.tools | map(.name) | index("get_weather")' > /dev/null
```